A bioinformatics engineer ran his group's research assistant on a lab server, with its data kept in a custom folder. Access has ended, he can't add the work to Claude, and he wants the old conversations saved as readable text. Claude Code can export chats from the standalone Claude Science app if he is allowed to use Claude Code with those chats, and some preparation comes first.

He must fully quit the standalone app before exporting. On a server, he runs:

```
claude-science stop
```

He then starts Claude Code on that same server. Someone who used the app on a personal computer quits it fully and starts Claude Code on that computer. Next comes the prompt asking Claude Code to export the chats to Markdown. Because he started the app with `--data-dir`, he adds his data folder's path to that prompt. The same applies to anyone who started the app with `--config`.